**Claude described the charts in my 40-page PDF, but it ignores the graphs in a 300-page report. What changed?**

The page count crossed a threshold. In uploaded PDFs of 100 pages or fewer, Claude analyzes both the text and the visual elements, such as images, charts and graphics. For PDFs from 101 to 1000 pages, Claude processes the text only and doesn't analyze visual elements. Your 40-page file fell in the first group and your 300-page report falls in the second. To have the graphs examined, divide the report into PDFs of no more than 100 pages each and upload the parts you need.